**`message.message` in the TypeScript Claude Agent SDK**

`message.message` on an assistant message in the TypeScript Claude Agent SDK is a nested `BetaMessage`. It has an `id`, which identifies the step (one request/response cycle in a `query()` call), and a `usage` object with the token counts `input_tokens` and `output_tokens`.

```typescript
// message is an assistant message
const id = message.message.id;
const inputTokens = message.message.usage.input_tokens;
const outputTokens = message.message.usage.output_tokens;
```

Messages from a turn that uses multiple tools share one ID, so totals need deduplication by that ID.